Deciding why a contact lookup is made, and on what legal basis, falls to the customer when the lookup runs through FullEnrich's sequence of third-party data providers. FullEnrich states in its Claude marketplace listing that it carries out such lookups as the customer instructs, under its Data Processing Agreement. A reader looking for the related CCPA commitments will find them in section 3 of that agreement. The service these terms cover is called Waterfall Enrichment.